**What do I pass to Terraform for the final cleanup of Anthropic's IAM bindings?**

*Anthropic confirmed they've stopped using our Google Cloud bucket. I inherited this setup and don't know the resource names or variables.*

With that confirmation from the account team, run a targeted destroy on five resources. It removes only Anthropic's grants on your Enterprise Frontier Safeguards (EFS, in beta) bucket. Replace the five example `-var` values with those from your last apply:

```bash
terraform destroy \
  -target=google_storage_bucket_iam_member.object \
  -target=google_storage_bucket_iam_member.list \
  -target=google_storage_bucket_iam_member.bucket \
  -target=google_storage_bucket_iam_member.review_object \
  -target=google_storage_bucket_iam_member.review_bucket \
  -var "project_id=acme-claude-storage" \
  -var "project_number=123456789012" \
  -var "organization_id=8a3f2c1e-5b7d-4e9a-a1c6-2f4e8d0b7c35" \
  -var "bucket_name=acme-claude-retention" \
  -var "region=us-east5"
```

Make sure that no pipeline still applies the setup file, since `terraform apply` would recreate the grants. The plan must add and change nothing, and destroy only `google_storage_bucket_iam_member` resources.